**Permission request for artifacts that use Claude**

An artifact that uses Claude shows the user a request the first time it does so, and the user chooses whether to allow it. Artifacts are tools and other content that Claude creates, such as an interactive debate simulator. Allowing the request lets the artifact draw on Claude's reasoning. In the debate simulator's case, that means generating counterarguments and evaluating the user's responses in real time, all within the tool itself.